**Q: My plan for a Claude Message Batch is to match result 1 to request 1, result 2 to request 2, and so on. That's safe, right?**

It isn't, because results may be given out of request order. Match them with `custom_id`, the developer-provided ID that you set on each request when you call the beta `POST /v1/messages/batches` endpoint.

Two rules apply. The `custom_id` must be unique for each request within the Message Batch, and it must match this pattern:

```
^[a-zA-Z0-9_-]{1,64}$
```

That means 1 to 64 characters drawn from letters, digits, underscores and hyphens. An ID such as `review_0042-a` fits, while `review 42` or `file.txt` does not, because spaces and periods are outside the pattern.